`insert` and `str_replace` differ in how they say where a change belongs. `insert` adds text at a specific line number. `str_replace` supplies old text along with the new text that takes its place. Both are commands of the Claude API text editor tool, which lets Claude view and modify text files. A supported model such as claude-opus-5-5 might use either of them after examining the file or directory, so the application should be ready to execute both.